An Expansion conversation, in the call-types guide of the Common Room plugin's call-prep skill, has the goal of identifying and closing an upsell, cross-sell or seat expansion. The guide advises finding the product areas with the highest recent adoption along with emerging teams or use cases. It says to lead with usage data that demonstrates value already delivered, and to present the expansion as a natural next step tied to the customer's business outcomes.